Noor is close to her usage limit this week, but she needs a full local backup of one sales deck from the old design site. She wonders whether exporting will use up what's left.

It won't. Downloading a project from standalone Claude Design is free and doesn't count toward usage limits. To download a single project:

1. Open the project in the standalone version.
2. Click "Share," or "Export" if the project has already moved to Claude.
3. Choose "Project HTML." For a slide deck like Noor's, it's under "More formats."
4. Keep "Project archive" selected and click "Export."

She gets a .zip file with every file in the project. Chats and comments aren't included. The standalone version closes on December 14, 2026, so she downloads before then.